**End of the day, and I want the self-hosted Claude Managed Agents containers off my laptop. Which command, and what survives it?**

Run this in the terminal that you keep for `docker compose`:

```bash
docker compose down --remove-orphans
```

It stops the Docker Compose stack by deleting its containers. Two things stay in place: the database, and the volumes that hold your sessions' files. Take care not to add `-v`, because `docker compose down --remove-orphans -v` deletes the database and is the first step of permanently erasing your agents, sessions and their files. If you had restarted the stack with the mock sign-in provider and this is a new terminal, run `export COMPOSE_FILE=docker-compose.yml:docker-compose.oidc.yml` there first.